**`inferenceIdpOidc` and `inferenceIdpAuthFlow`**

`inferenceIdpOidc` holds the OpenID Connect settings for identity provider sign-in to Amazon Bedrock in Claude Desktop on 3P (2.7032.0 or later). It takes the same fields as `inferenceGatewayOidc`, the gateway provider's key, and the identity-provider application is registered the same way. `inferenceIdpAuthFlow` selects how users sign in: the value `broker` uses the OS identity broker instead of the browser. The broker option works with Microsoft Entra ID only.